**Q: When quote-build has a routing or past job hours for an operation, how does it set low, expected and high?**

A: The quote-build skill in the Claude for Manufacturing plugin ranks hour sources on a four-rung ladder, and the method depends on the rung. At rung 1, a routing for the part and revision being quoted, the routing standard is the expected value. Low and high come from recorded actuals for the same operation where those exist. Where they don't, the range is a single point, printed as "no spread available". At rung 2, actual hours from closed production work orders, the expected value is the median of the recorded work orders, and the lowest and highest of them become the low and the high.